**Q: My per-person Claude Tag rows don't add up to the Claude Tag total, and the IDs don't match our claude.ai user IDs. What am I missing?**

Both results are expected. In the legacy Claude Enterprise report `GET /v1/organizations/analytics/usage_report` (API key scope `read:analytics`), `claude_tag_user_id` is a Slack user ID such as `U0123ABCDEF`, not a claude.ai user ID. It is populated only with `group_by[]=claude_tag_user_id`. It is null for usage that is not Claude Tag (Claude in Slack), and also for Claude Tag usage that isn't attributed to a single user, such as `monitoring` usage and `proactive` usage that Claude initiated. Per-user rows can therefore sum to less than the Claude Tag total. One restriction applies: it cannot be combined with `group_by[]=rbac_group_id` or the `rbac_group_ids[]` filter.